**Record, print, join, read: the order of steps for an async Claude stream in Java**

Four things happen in sequence when an asynchronous stream should both display text and leave a `Message` behind. Each event is recorded, its text is printed in the same expression, the calling code joins on the stream's completion, and the message is read last. In the Anthropic Java SDK these steps map to `accumulate(event)`, the `flatMap` chain attached to its result, `onCompleteFuture().join()`, and `message()` on a `MessageAccumulator`. Below, `createParams` holds the request parameters.

```java
MessageAccumulator messageAccumulator = MessageAccumulator.create();
client.async().messages().createStreaming(createParams)
    .subscribe(event -> messageAccumulator.accumulate(event).contentBlockDelta().stream()
        .flatMap(deltaEvent -> deltaEvent.delta().text().stream())
        .forEach(textDelta -> IO.print(textDelta.text())))
    .onCompleteFuture()
    .join();
Message message = messageAccumulator.message();
```